At quarter end, an investor relations manager has a whole batch of capital-account statements ready for the fund's investors. She wants one last review across all of them before anything leaves the office.

The `statement-auditor` component of the Statement Auditor plugin in the Claude marketplace handles batches. It audits pre-generated LP capital-account statements, where an LP is a limited partner in the fund, against the fund NAV (net asset value) pack before distribution. The audit ties out three things: balances, allocations and fees. Tying out means confirming that a figure on a statement agrees with the fund's figure, and the component flags discrepancies where they don't.

Its listing says to use it as the final check, so she runs it once the statements are generated and before they are sent.